Roughly 500 pages of text or more can fit into one conversation with Claude, so a user can upload lengthy documents and have them considered together. Measured in tokens, that capacity is 200K+. Users on Pro, Max, Ultra, Team and Enterprise plans can reach up to 1M tokens, provided they are working with a supported model. The name for this capacity is Claude's context window.